**`deny_message` in Claude Managed Agents**

`deny_message` is an optional field on a `user.tool_confirmation` event, the event that answers a paused tool call in Claude Managed Agents. It accompanies `"result": "deny"`. The text is delivered to the agent as the tool result of the rejected call, so the agent can adjust its approach.

```json
{ "type": "user.tool_confirmation", "tool_use_id": "sevt_def456", "result": "deny", "deny_message": "Read .env.example instead" }
```

Here the agent receives "Read .env.example instead" as the result of the call that was refused.